The link in a linked cloud account counts as proof of ownership for one reason: its setup can be run only by a person who administers the AWS account, Google Cloud project, or Azure subscription. Anthropic therefore treats the account as your organization's, and programs that you're approved for can apply where you use Claude. Linking includes granting verification access, which gives Anthropic read access to your cloud. That access isn't the same on each cloud, and you can remove it later.